**Q: More safeguards sounds like the safer home for sensitive data. Should our clinical workload, which contains health records, move into the EFS workspace?**

No. Despite the name, Enterprise Frontier Safeguards (EFS, in beta on Claude Platform on AWS) is not a HIPAA-eligible service, and your Business Associate Agreement (BAA) does not cover it. Protected health information (PHI) must never be sent to a workspace that uses EFS. A different workspace isn't the fix either: PHI workloads belong in a separate organization that has HIPAA readiness turned on. HIPAA readiness needs a BAA with Anthropic, and an organization with HIPAA readiness on can't get EFS, so the two kinds of traffic end up in two organizations.